**Q: How do I get the Jira and Datadog plugins into Claude Tag?**

It takes two steps. First add the `anthropics/claude-tag-plugins` repository as a plugin marketplace, then install each service you want from it:

```bash
# Add the marketplace first
claude plugin marketplace add anthropics/claude-tag-plugins

# Install the services you use
claude plugin install jira@claude-tag-plugins
claude plugin install datadog@claude-tag-plugins
```

The order matters, because the marketplace has to be added before the installs. Each install command names one plugin followed by `@claude-tag-plugins`. After installation, the skills inside each plugin activate automatically whenever they are relevant to what @claude is working on.